Working from a train with patchy internet, Callum kept his hand near the keyboard whenever Claude Code was answering. Sometimes the response stopped arriving halfway and never continued, and his habit was to kill the process and start over.

What he saw was a stalled API stream. A stream is a response delivered in pieces as it is produced, and a stalled one has stopped sending data. Claude Code 2.1.105 (April 13, 2026) improved how it handled this case. Streams aborted after 5 minutes of no data, and Claude Code retried the request non-streaming instead of hanging indefinitely.

On version 2.1.105, Callum could leave a frozen response alone and let the retry happen, keeping in mind that the abort came only after 5 minutes without data. Running `claude --version` showed which version he had installed.